The "Paths" best practices in the plugin-structure skill's manifest reference cover component paths, the entries in a Claude Code plugin's `plugin.json` that say where commands, agents, hooks and MCP server configuration are located. They advise using the defaults when possible, which minimizes configuration, and grouping related components logically. Custom paths should be documented with the reason for the non-standard layout, and path resolution should be tested on multiple systems. The skill is part of the plugin-dev plugin in anthropics/claude-plugins-official.